Spend-threshold alerts in Claude Enterprise notify admins when spending reaches 75% and 90% of an org-level spend limit, meaning the cap set for the organization as a whole. Anthropic announced the alerts on July 2, 2026 and said that they give admins time to raise the cap before anyone gets blocked mid-task.